Ingrid runs the tooling for a small marketing agency and is writing her first Model Context Protocol (MCP) server. It offers a campaign-brief prompt, and her draft handler simply returns the finished wording as one loose string. She wants to know what shape clients expect.

In MCP specification version 2026-07-28, the result a server returns for a `prompts/get` request is a `GetPromptResult` object:

```ts
interface GetPromptResult {
  _meta?: ResultMetaObject;
  resultType: string;
  description?: string;
  messages: PromptMessage[];
  [key: string]: unknown;
}
```

Two fields are required. The `resultType` string lets the client determine how to parse the object, and `messages` is an array of `PromptMessage` objects, each with a `role` and `content`. Ingrid's wording belongs inside such a message. She may add a `description` of the prompt and a `_meta` object of type `ResultMetaObject`, both optional, and the last line of the interface permits additional keys.